**Worked example: a team on Amazon Bedrock wants to use Claude**

*Situation.* An engineering team has chosen Amazon Bedrock as the place where it runs models. A developer proposes Anthropic's Claude for a new project, and the team lead asks whether that choice would mean leaving Amazon Bedrock.

*Answer.* It would not, because Amazon Bedrock is one route for running Claude models. The team can keep its choice of service and still use Claude.

*Follow-up questions.* The lead then raises four practical points. Each matches an article in the Amazon Bedrock collection of the Claude Help Center, which is Anthropic's support site.

- To start using the models, the developer opens "How do I get access to Claude in Amazon Bedrock?"
- To check regional availability, the lead reads "What AWS Regions are Claude models available in Amazon Bedrock?"
- For technical reference material, the relevant article is "Where do I find Claude in Amazon Bedrock documentation?"
- When a problem appears later, the team consults "I use Claude in Amazon Bedrock. Who do I contact for customer support inquiries?"

A new colleague who has never met the service can begin with "What is Amazon Bedrock?" The sixth article in the collection concerns how to learn more about Amazon and Anthropic's strategic collaboration.